**Reference card: scope, output and consent for `claude ultrareview`**

The `claude ultrareview` subcommand runs Claude Code's research preview cloud code review from CI or a script.

**Scope**

```bash
claude ultrareview
claude ultrareview 1234
claude ultrareview origin/main
```

The first form reviews the diff between the current branch and the default branch. The second reviews pull request 1234 on `github.com`. The third reviews against `origin/main` as the base branch.

**The whole-repository fallback**

A branch may share no history with its base, or the repository may have no base branch to compare with. No merge base exists in those cases, and ultrareview covers every tracked file instead of a diff.

**Consent**

Who runs the command matters. A person who runs it has thereby agreed to the fallback and to the billing and terms prompt, so the run continues without confirming them. If Claude runs it on the person's behalf, for instance with the Bash tool, Claude Code refuses the whole-repository review.

**Output format and wait time**

```bash
claude ultrareview origin/main --json --timeout 20
```

Here `--json` replaces the formatted findings with the raw `bugs.json` payload. The `--timeout <minutes>` flag limits the wait to 20 minutes. Leaving it out gives the 45-minute default.

**When a different tool fits**

The subcommand always involves a CLI step. For automatic reviews of GitHub pull requests, Code Review connects to the repository directly and posts its findings as inline PR comments without one.